# Design note: roles and Claude Code cloud environments on Team and Enterprise plans

Control over cloud environments is divided between Owners and the Admin and User roles.

## Owners

Shared environments, which every member of the organization can use, are created by an Owner. The **Cloud environments** page at claude.ai/admin-settings is where Owners create, edit and archive them, giving each a name, a network access level, `.env`-format environment variables and a setup script. Self-hosted environments are managed on that page too, and an Owner can delete one there. No delete option exists for an Anthropic-hosted environment, either on the page or in the environment dialog, so archiving is the way to retire it.

The environment selector isn't an editing surface for shared environments. Its settings icon opens a summary that even an Owner can only read.

When a shared environment's sessions need an API key, an Owner edits the environment on the **Cloud environments** page and adds a network secret, a key that Anthropic's agent proxy attaches to requests. The key must stay out of the variables, since members' sessions read those.

## Admins and Users

Despite its name, the Admin role can't open the **Cloud environments** page. Admins and Users ask an Owner for secrets on shared environments.

On their own Anthropic-hosted environments, they add secrets themselves: select the **Network secrets** row, then **Add secret**, and fill in one **Host** and a **Secret type**. The type is either **Username and password** or **Token**, for a key carried in a request header. A token goes in the **Token** field, and **Header** changes when the API uses a name other than `Authorization`, such as `X-Api-Key`. The form's **Add secret** button saves it.